**Q: If my conversation gets too long for the AI, I assume quality fades slowly and I'll get an error before anything is lost. Right?**

Neither assumption is safe. Claude Academy's AI Capabilities and Limitations course describes the context window, the fixed-size workspace an AI model can attend to, as having a cliff rather than a gradient. Other properties of AI models degrade gradually, but this limit is hard-edged: things work until they don't. The failure mode is silent truncation, meaning material gets cut from the window without notice, and the model cannot attend to anything outside the window. You won't always be warned when it happens, so the absence of an error message doesn't prove that a very long document or conversation still fits.